**Recipe: collecting evidence before reporting a Go SDK problem**

A developer notices that a Claude API response seems to hold data that never shows up on the Go struct and wants to ask the maintainers about it. The Anthropic Go SDK takes questions, bugs and suggestions as issues on its GitHub repository, `github.com/anthropics/anthropic-sdk-go`. These steps produce a report that someone else can follow.

1. **Check the package reference.** Look up the response type at `pkg.go.dev/github.com/anthropics/anthropic-sdk-go/v2` to see whether the property is defined.

2. **State the version.** An import of `github.com/anthropics/anthropic-sdk-go/v2` identifies version 2 of the SDK, and 2.0.0 is the first release to use Claude API version `2026-10-21`.

3. **Print the raw JSON at each level.**

```go
message, err := client.Messages.New(context.TODO(), anthropic.MessageNewParams{
	MaxTokens: 1024,
	Messages: []anthropic.MessageParam{
		anthropic.NewUserMessage(anthropic.NewTextBlock("Define a monoid.")),
	},
	Model: anthropic.ModelClaudeOpus5_6,
})
if err != nil {
	panic(err.Error())
}

fmt.Println("whole:", message.RawJSON())
fmt.Println("id:", message.JSON.ID.Raw())
for name, field := range message.JSON.ExtraFields {
	fmt.Println("extra:", name, field.Raw())
}
```

The first print gives the full response as a string. The second shows the pattern for a property that the struct does define: call `Raw()` on its entry under `JSON`. The loop covers the remaining case. `ExtraFields` has the type `map[string]respjson.Field`, its keys are property names, and it holds the properties for which the struct has no definition. When the name is already known, index the map directly, as in `message.JSON.ExtraFields["my_field"].Raw()`.

4. **Open the issue** with the SDK version, the request code and the relevant lines of output.